**Can I send plain Messages API calls through my self-hosted Managed Agents server?**

*I pointed my one SDK client at our self-hosted Claude Managed Agents server, thinking it would stand in for the whole Claude API. Agent sessions run fine, but my direct message calls come back as not found.*

That result is expected. A self-hosted Claude Managed Agents server answers with a `404` error for the Messages API and for other APIs outside Managed Agents.

Split the traffic across two SDK clients. Leave the existing client pointed at your server for Managed Agents work such as agents and sessions. Create a second client that calls the Claude API or your inference provider, and route your Messages API requests through that one.